**Following a Managed Agents session as it runs**

To receive what happens in a Managed Agents session, such as user messages, custom tool calls and status changes, open a server-sent event stream for that session. Place the session id between `/v1/sessions/` and `/events/stream`, use the host `api.anthropic.com` for the Claude API, and issue a `GET`. The resulting URL, `https://api.anthropic.com/v1/sessions/$SESSION_ID/events/stream`, is the beta endpoint named Stream Events.